**Security question on MCP event webhooks: could a strange upstream event ID interfere with the signature if it were used as the delivery ID?**

It could, which is one reason the MCP Events extension (SEP-3415, created 2026-10-05, Final) doesn't use it that way. The `eventId` identifies the upstream event and may be controlled by the upstream system, so it could make the signed string ambiguous. The `webhook-id`, which identifies a single delivered message, is generated by the server. It is always header-safe and contains no `.`, so it cannot introduce that ambiguity. The separation also matches common practice, because off-the-shelf webhook infrastructure such as Svix generates `webhook-id` itself.